A rewording of an MCP (Model Context Protocol) governance rule that shifts its meaning, its scope or its applicability is classed as substantive, however small the edit looks. Only corrections of typos, clarifications, repairs of broken links and rephrasing that preserves meaning are treated as editorial. The Governance Working Group set this boundary, the "editorial vs. substantive" line, deliberately tight.